**Effort level after an unexpected model change**

Ren, a graduate student analyzing simulation code, picks an effort level in Claude Code and wants it to stay put. Once, a message of his was flagged and Claude Code switched models automatically. He then found the effort level at the new model's default, and ever since he has checked and reset it by hand after any such switch.

That chore ended with Claude Code 2.1.287, released on October 1, 2026. The release changed automatic model switches after a flagged message to keep the user's current effort level instead of taking on the new model's default.

Updating is all Ren needs to do, and `claude --version` shows what he has installed. The change concerned this particular case: a switch that Claude Code makes automatically after a message is flagged.